**Starting and stopping Zoom breakout rooms, and what to check when they won't start**

If breakout rooms cannot start in an app built on the Zoom Windows Meeting SDK, the Zoom plugin's example (anthropics/knowledge-work-plugins) advises confirming two things: that the rooms exist and that users are assigned. It detects this condition through a false result from `CanStartBO()` and returns without starting. After creation, rooms are run by the Admin role, whose interface `IBOAdmin` supplies `StartBO()` to begin and `StopBO()` to finish.

```cpp
void StopBreakoutRooms(IBOAdmin* admin) {
    if (!admin) return;
    
    bool success = admin->StopBO();
    std::cout << "[BO] Stop rooms: " << (success ? "OK" : "FAILED") << std::endl;
}
```